**Settlement tools in the Cashfree connector**

The Cashfree connector for Claude includes six settlement tools in its Claude marketplace listing:

```
get_next_settlement_date
get_instant_settlement_rates
get_on_demand_charges
get_on_demand_daily_limit
get_on_demand_eligible_funds
get_on_demand_settlement_activation_status
```

Every one of the six names begins with `get`, and four share the prefix `get_on_demand`. Managing settlements is one of the tasks that the listing says Claude can handle through the connector.